# How to work through network errors when downloading Claude Code

The Claude Code installer downloads from `downloads.claude.ai`, so filters, proxies and certificate problems between your machine and that host surface as install or update errors.

**Step 1: see what the server returns.** When `claude install` or `claude update` says `did not return a version`, request the latest version yourself:

```bash
curl -s https://downloads.claude.ai/claude-code-releases/latest
```

PowerShell users type `curl.exe` in place of `curl`. Output that isn't a version number means `downloads.claude.ai` has to be allowed through your network filter or proxy. Retry the install or update after that.

**Step 2: sort out curl write failures.** `curl: (56) Failure writing output to destination`, and `curl: (23)` coming from a `curl ... | bash` pipeline, call for a connectivity check or an alternative installer. A `curl: (23)` that occurs while saving `install.cmd` or an apt signing key is different: download to a folder that you can write to.

**Step 3: match the certificate message.**

| Message | Fix |
| :- | :- |
| `TLS connect error` or `SSL/TLS secure channel` | Update CA (certificate authority) certificates |
| `unable to get local issuer certificate` | Configure corporate CA certificates |
| `CRYPT_E_NO_REVOCATION_CHECK` or `CRYPT_E_REVOCATION_OFFLINE` | Work around blocked revocation checks |

**Step 4: repeat interrupted downloads.** After `The connection dropped while downloading the update` or `Download timed out: exceeded the total deadline`, run the update once more or set your proxy. `Release verification failed for Claude Code` also calls for a second attempt with `claude update` or `claude install`. A red `Auto-update failed · Run claude doctor` in the session footer is handled by running `claude update` from your shell.